**Q: I assumed every Level 1 competitor gets its own row in the asset-comps Main rivals table. Correct?**

Not quite. The asset-comps skill in anthropics/life-sciences fills that table with competitors it classes as Level 1, but two groups of them share one row per group, placed by the group's latest stage. One group is same-target programs that haven't reached Phase 2. The other is programs confined to one country outside the US and EU, under review or in trials there only, and approved nowhere for the indication.

A program under FDA or EMA review, or in trials in the US or EU, keeps its own row and paragraph. A group row names every program with its company and stage, and their cited figures go in the Pipeline table.